**We track workflow runs in Claude Managed Agents by watching their events. If our cleanup job deletes a session with a run still open, will we be told that the run ended?**

You won't. After a delete succeeds in Claude Managed Agents (beta), no `workflow_run` event reports the end of that session's runs, so a tracker waiting for one never receives it. The delete isn't guaranteed to succeed either: with a workflow run open, it might return a 400 error even though the session is `idle`. Have the cleanup job settle the runs first, by sending a `user.message` that asks the agent to stop them or by waiting until every run has ended. The job can then delete the session when its status is `idle`.